The error "That connector is already installed." appears when an Owner or Primary Owner of a Claude Team or Enterprise organization tries to approve a member's request for a connector the organization already has. Declining is the right response there. For other requests, approval adds the connector, and a decline can be paired with a block that stops further requests until an owner adds it. These choices are made on the Requests tab, found under Notifications in Organization settings, or on the Home page instead where one exists.